The manager of a mechanical services shop sees a 92 beside an applicant whose resume never mentions work orders or controls, and he wants to check the arithmetic. The hiring-screener skill in Anthropic's small-business plugin scores a rubric criterion with no evidence as a dash. Per its `rubric.md` file, the weight behind a dash comes out of both sides: the points earned and the weight assessed. Its sample reads:

```
Candidate 12: 5 years commercial rooftop (3), diagnostics on packaged
units (3), direct customer contact (2). Work orders and controls not
evidenced — scored as dashes.
73.3 points earned of 80 assessed weight = 92.
Evidence quoted for each.
```

He can reproduce the number himself: 35 + 25 + (20 × 2/3) = 73.3, over the 80 of weight actually assessed. The 20 behind the two dashes is excluded, and every scored criterion carries quoted evidence.